`StopIteration` appears in the error tracker of a camera rental shop's support router. The developer had written a generator that looks for Claude's written answer among the parts of the response, but gave it nothing to fall back on when no such part exists.

A Claude Messages API response carries its content as a list of blocks in `message.content`, and each block has a `type`. Anthropic's Python ticket classifier, which calls Claude Haiku 5.5 (`claude-haiku-5-5`), selects by that type and supplies a default:

```python
summary_and_intent = next(
    (block.text for block in message.content if block.type == "text"), ""
)
```

The expression yields the text of the first `text` block, wherever it sits in the list, and skips blocks of other types. With no `text` block, it yields an empty string. The example runs this line only after checking that `message.stop_reason` is not `"refusal"`, since a declined response has no complete text to parse.